Once a user deletes a chat in claude.ai, an administrator has no way to fetch its messages afterward. The outcome is identical when the organization's retention policy removes content, when a remote (cloud) session is deleted, or when an integration hard-deletes content by API call. In all four cases the content is unrecoverable through the Compliance API, so exports of anything worth retaining must run ahead of deletion.